# Design note: when a Security posture reconciliation job should raise an alert

**Context.** A job that stores attestation activities from the Claude Compliance API's Activity Feed in a SIEM (security information and event management) system compares them daily with the Security posture endpoint. The comparison exists because the feed can deliver late and the endpoint holds only current results. Consumers that just report current results need no such job.

**Confirm before acting.** A Look into verdict waits until the next run that reads the organization repeats it.

**Model "not read" as its own outcome.** A 404 (returned on every run for an organization the endpoint does not serve) and calls that fail after retries, such as repeated 429s, both leave the organization unread. Such a run is no evidence of change, and it neither advances nor restarts a pending wait.

**Persist the first run.** Keep the `evaluated_at` from each organization's first 200. Row 6 of the decision table depends on it.

**Bypass the wait for row 6.** The newest activity is `attested`, `changed`, or `renewed` with `completed`, created after the first run. On the first run that compares it, `attestation` is `null` and `status` is `failed` with a `current_value`. A failing check may be displayed as Passed on the Security posture page, so the job flags it immediately. Outside row 6, a `completed` activity with a `null` attestation is Expected unless `status` is `not_attested`, or `failed` with a `null` `current_value`.

**Route rows 10 and 11 elsewhere.** These missing-activity cases use the placeholder rules.

**Track acted-on states.** When `attested_at` equals that newest activity's `created_at` and `state` is `review_due`, `check_passing`, or `setting_changed`, the attestation is out of effect (Expected). The job acts once per new state without awaiting an activity and clears that memory on a return to `in_force`.